**The one query option when downloading an Artifact version**

ZIP is the only archive format a caller can request when downloading one version of an Artifact through Anthropic's Compliance API. No other format value exists, and no other query option exists on that request. The choice is made by passing the string `zip` in the URL's query string, which is optional. The parameter that carries it is `multi_file_format`, on the Download Code Artifact Version Content endpoint (`GET /v1/compliance/apps/code/artifacts/{artifact_id}/versions/{version_id}`).